Owen plans conferences. For each event his agency starts a new copy of the same planning checklist, hands it to a lead and sometimes removes one that was started by mistake. The checklists live in Process Street, and he wants to know which of these steps are reachable from Claude.

The Process Street integration on the Claude marketplace includes seven tools for workflows and workflow runs: `listWorkflows`, `listWorkflowRuns`, `getWorkflowRun`, `createWorkflowRun`, `deleteWorkflowRun`, `assignWorkflowRun` and `listWorkflowRunAssignees`. Going by the names, `createWorkflowRun` matches starting a checklist, `assignWorkflowRun` matches handing it over and `deleteWorkflowRun` matches removing it. The other four list or fetch information, including a run's assignees. The listing also states that users can retrieve workflow details, inspect run history and trigger new runs.